**Reviewing a teammate's Linked billing code. What should the JSON they POST to `https://auth.claude.com/v1/oauth/par` contain?**

That POST is the pushed authorization request for Linked billing (Claude Platform beta). Compare it with these twelve fields, shown as a Python dictionary:

```python
{
    "response_type": "code",
    "client_id": CLIENT_ID,
    "redirect_uri": "https://app.example.com/claude/billing/callback",
    "scope": "billing:attribution",
    "connection_type": "organization_shared",
    "connection_auth_target": "platform",
    "user_profile_id": user_profile_id,
    "state": state,
    "code_challenge": code_challenge,
    "code_challenge_method": "S256",
    "client_assertion_type": "urn:ietf:params:oauth:client-assertion-type:jwt-bearer",
    "client_assertion": client_assertion,
}
```

Check that `redirect_uri` is your app's registered one and that `user_profile_id` names the profile standing for this customer. The `code_challenge` is made from the PKCE code verifier. The client assertion is a JWT from your identity provider for your app's **Expected audience**; when it's kept in the file that `CLIENT_ASSERTION_FILE` names, read it for each request, because it rotates.